One state path for callback dispatch, instead of listeners spread over several widgets, is the recommended structure when a Flutter app handles Zoom Video SDK event callbacks inconsistently. Order is the other part of the fix, since the event listener should already be registered before critical actions take place. The partner-built Zoom plugin for Claude gives this guidance in the Flutter troubleshooting guide of its Video SDK skill.